A team behind a recipe-planning app sets up its Claude agents by hand, and nobody can say who changed a prompt last week or why. They want those changes to show up in pull requests like any other code.

The `ant apply` command of the `ant` CLI for Claude Platform fits this need. It reads files and creates or updates the matching Claude API resources: agents, environments, skills, memory stores, deployments, and vaults. Because each resource is a file in the repository, a prompt edit goes through the same review as an application change.

The team needs `ant` CLI version 1.30.0 or later. They describe a resource in a file and pass its path to the command:

```bash
ant apply agents/summarizer.md
```

A few features need newer releases, such as vault files, which require version 1.34.0 or later.